# How to rewrite an `rm` that Claude Code flags

Before an `rm` or `rmdir` runs, Claude Code checks whether its target is a critical path, meaning a protected directory such as the filesystem root, your home directory, or your working directory. Some targets built from variables or substitutions count too. No allow rule approves a recognized one, and the right rewrite depends on the shape of the target.

**1. A glob or trailing slash under a variable such as `$DIR`.** An empty variable turns `rm -rf "$DIR"/*` into a removal from the root. Write a literal path, or guard every expansion so the shell stops with an error when the variable is unset or empty:

```bash
rm -rf "${DIR:?}"/*
```

When all expansions are guarded, the command passes this check. In `bypassPermissions` mode it then runs without a prompt, unless a different critical-path check flags it. For this shape, the prompt names the offending `rm` and explains the rewrite.

**2. The same shape under a variable that is normally set, such as `$HOME`.** Replace the variable with a literal path.

**3. A variable assigned from a directory-printing substitution.** In `D=$(pwd); rm -rf "$D"`, the value can name your working directory. Changing it to `"${D:?}"` doesn't clear the check, since the variable isn't empty. Use a literal path here as well.

**4. A target that is only command substitution output.** Claude Code can't check the target of a recursive removal like `rm -rf "$(cmd)"` before it runs. Split the work in two: run the substitution alone, read the paths it prints, then remove those literal paths. The prompt gives Claude the same instruction.